**Permission mode as the reason no watch starts**

When `/ship` or `/steward` in Claude Code doesn't lead to Claude following your pull request, the session's permission mode is one setting to check. Changing modes resolves this cause, although plan mode isn't a valid choice for the replacement. The mode that keeps a watch, Claude's continuing work on the pull request, from starting is `bypassPermissions`.